Dana manages a small design team at a furniture retailer, and one of her designers asked whether there was a ready-made way to get icons while working with Claude. Before saying yes to anything, Dana wanted to know who stood behind such a tool and where it was listed.

The answer she found was Streamline Icons, a plugin listed in the Claude marketplace on claude.com. The listing names Streamline as its maker, so the company that supplies the icons is also the one that built the plugin. It also carries the label "Anthropic verified". Dana could check all three details herself at https://claude.com/marketplace/plugins/streamline-icons: the plugin's name, the line "Made by Streamline", and the verification mark. With those in hand, she forwarded the page to her designer.